**Q: Sometimes I want a downloaded Claude file written to disk, and other times I only want its text in a variable. Different download methods in C#?**

Same method, two ways to read the result. In the Anthropic C# SDK (12.41.0 or later, no beta header), `client.Files.Download` returns an `HttpResponse`, and you choose how to consume it.

`ReadAsStream()` gives you a `Stream`, which fits the disk case because you can copy it to a file:

```csharp
using var download = await client.Files.Download("file_011CNha8iCJcU1wXNR6q4V8w");
await using Stream body = await download.ReadAsStream();
```

For the text case, call `ReadAsString()` on the response instead, which reads the Files API content as a string.